The `request-id` response header carries the ID to include when reporting a request to Anthropic. The Anthropic TypeScript SDK copies it into `_request_id` on the top-level object that most methods return. Nested objects do not have the property, and neither do messages built from a stream. With `client.messages.stream()`, the ID is in `stream.request_id`, readable in a `text` event handler or after `await stream.finalMessage()`.

```typescript
const message = await client.messages.create({
  max_tokens: 1024,
  messages: [{ role: "user", content: "Hello, Claude" }],
  model: "claude-opus-5-6"
});
console.log(message._request_id);
```